**Q: I used to reset the thinking budget by sending `set_max_thinking_tokens` with no value. Now the budget stays where it was. How do I get the default back?**

Send `null`. Version 0.3.283 of the Claude Agent SDK for TypeScript changed the `set_max_thinking_tokens` control request so that omitting `max_thinking_tokens` leaves the session's thinking budget unchanged. Resetting it to the session default takes an explicit value for the field:

```ts
max_thinking_tokens: null
```

From 0.3.283 on, a missing field and a `null` field mean different things: the first keeps the current budget, and the second restores the session default.